**Users say they can't add files to projects in Claude Desktop on 3P. We only allow a code repo and a Dropbox folder. Related?**

Very likely. In Claude Desktop 20.24353.0 or later on third-party (3P), if the managed `allowedWorkspaceFolders` list leaves out `~/Claude/Projects`, the app stores files added to a project in `Claude/Projects` inside a listed folder that is in the user's home folder. It skips some folders when choosing, and code repositories and Dropbox folders are among them. When the list has no folder the app can use, users can't add files. Listing a folder such as `~/Documents/Claude` gives the app a place, `~/Documents/Claude/Projects`. Anyone the user shares that listed folder with can read the project's files.